**Reference table: what moves token use after a switch to Claude Fable 5.2**

Effort is the Claude API setting that governs how much the model thinks and how many tokens it uses. A harness is the code that assembles each request. Three inherited habits affect spend on Claude Fable 5.2.

| Habit | What is known | What to do |
|---|---|---|
| The harness writes a token budget and the remainder into the prompt. | The budget's size changes how much the model spends. Removing a large one lowered cost with equivalent performance in Anthropic's coding tests at `high` and `xhigh`. | Test your tasks without the text. |
| The prompt says "answer directly without deliberating." | Claude Fable 5.1 usually complied. Claude Fable 5.2 still thinks at `medium` and above. | Delete the line and lower effort. |
| The harness edits earlier turns and the invalid thinking is dropped. | The model may think again and emit more output tokens. | Measure output tokens on your tasks. |

Two rows need qualification. The budget result concerns words in a prompt. The API's task budgets are a separate beta feature that the testing did not cover.

The last row applies on the Messages API once you set `thinking.block_binding.prefix_mismatch_behavior` to `"drop_block"`, a beta option that requires the `thinking-binding-controls-2026-08-01` header. Without it, the Messages API rejects a request containing invalid thinking blocks, whereas the Message Batches API discards them by default. Anthropic's test dropped earlier thinking on every turn, which is the worst case, and Claude Fable 5.2 thought again and used more output tokens. The increase in your system depends on how often your harness rewrites history, so gather your own numbers before you depend on `"drop_block"`.